The Meta Ads by Markifact plugin in the Claude marketplace includes three components. The first is named Markifact and connects to api.markifact.com. The second, getting-started, gives onboarding and guidance on the plugin's workflow. The third, meta-ads, is for working with Meta Ads, meaning Facebook and Instagram ads, through Markifact.